A platform engineer is migrating a large codebase with Claude Code, Anthropic's agentic coding tool. She has the main session hand one service to a helper agent, but that service is big enough that she wants the helper to split its share among further helpers. She asks whether delegation can go more than one step down.

It can, as of Claude Code 2.1.172. The helpers are called sub-agents, and that release let sub-agents spawn their own sub-agents. The nesting has a limit: it goes up to 5 levels deep. On 2.1.172, a sub-agent handling her service can therefore start sub-agents of its own, and those can do the same, as long as the chain stays within 5 levels.